**Q: I'm porting a script that reads skill versions from api.anthropic.com over to Microsoft Foundry. What has to change in the URL and the auth header?**

Three things change for the beta Get Skill Version call on Microsoft Foundry. The host becomes your Foundry resource's address under `services.ai.azure.com`, the path gains an `/anthropic` prefix before `/v1`, and the key moves from `Authorization: Bearer` to an `api-key` header:

```bash
curl https://$ANTHROPIC_FOUNDRY_RESOURCE.services.ai.azure.com/anthropic/v1/skills/$SKILL_ID/versions/$VERSION \
    -H 'anthropic-version: 2026-10-21' \
    -H "api-key: $ANTHROPIC_FOUNDRY_API_KEY"
```

Here `ANTHROPIC_FOUNDRY_RESOURCE` holds the resource name and `ANTHROPIC_FOUNDRY_API_KEY` holds the Foundry key. The `anthropic-version: 2026-10-21` header and the `/v1/skills/$SKILL_ID/versions/$VERSION` portion stay as they were.